**typescript-sdk pull request #3209**

Pull request #3209 in the `modelcontextprotocol/typescript-sdk` repository is listed as a reference implementation in SEP-3415, the Model Context Protocol (MCP) Events extension proposal created 2026-10-05. It implements the extension in the official MCP TypeScript SDK for both the server and the client. All three delivery modes are covered: poll, push and webhook. The code sits under experimental `ext/events` subpaths, and the SEP reported the pull request as still in review.